# How Claude Tag settings are inherited

Claude Tag settings determine how Claude behaves in Slack, and they are stored at three levels. From nearest to broadest, these are the channel, the workspace that the channel belongs to, and the organization's Slack defaults. A level is also called a Claude Tag scope. Two kinds of channel can have one more level: a code channel, which was started from another channel, and a channel shared across an Enterprise Grid.

The Claude Tag API, in beta for Claude Enterprise organizations only, updates the channel and workspace levels. It can't change the Slack defaults. An organization owner edits those in claude.ai, mostly on the **Slack** page of the Claude Tag settings.

Inheritance is resolved separately for each setting. A channel that stores one value doesn't stop inheriting the others. It can turn Claude on inside a workspace that turns Claude off and still use the workspace's model.

Most settings follow a nearest-level rule. The boolean `enabled`, which controls whether Claude is on, is one: the closest level that sets it decides, and Claude is on (`true`) when no level sets it.

Two settings depart from that rule:

- **`instructions` accumulates.** The text from every level applies, joined broadest first with a blank line between the pieces. Channel text is added after workspace text and doesn't replace it. With no text at any level, the value is `null`.
- **`reply_mode` isn't inherited.** This reply mode object controls how Claude takes part in the channel, and only the channel's own value counts. A channel that stores none has `null`.